Ruth writes public notices for a city clerk's office. On Claude for Government Web, her project told Claude to keep drafts short and use a fixed heading format. After she imported the project into Claude Desktop, the drafts ignored those rules, and she started retyping them in every message.

The behavior is expected. A project imported from Claude for Government Web that had instructions shows a notice in Claude Desktop, and Claude won't follow those instructions until the user accepts them. Ruth has two ways to accept. Review instructions lets her edit the instructions and save them, which suits her if the heading format has changed. Use as is accepts them without edits. Once she has chosen either one, she can stop repeating the rules by hand.